A command like `FOO=bar python3 app.py`, in which an env var prefix comes before an interpreter, can run in Claude Code without a prompt. This applies when strict sandbox mode has been set in user settings, managed settings or settings passed with `--settings`. The behavior is an improvement to sandbox auto-allow that shipped in Claude Code 2.1.292.